**Letting Claude fetch a document by ID**

Suppose a Model Context Protocol (MCP) server holds documents in a Python dictionary called `docs`, and Claude should be able to read one. The function needs two steps: check that the requested ID is a key, raising `ValueError` when it is absent, and otherwise return the stored text. With a `FastMCP` server named `mcp` (MCP Python SDK, version 1) and Pydantic's `Field` for the argument description, the function `read_document` becomes the tool `read_doc_contents`:

```python
@mcp.tool(
    name="read_doc_contents",
    description="Read the contents of a document and return it as a string."
)
def read_document(
    doc_id: str = Field(description="Id of the document to read")
):
    if doc_id not in docs:
        raise ValueError(f"Doc with id {doc_id} not found")

    return docs[doc_id]
```